Tier 1b, the hybrid tier of the Claude Cookbook recipe "Hosting your agent", adds a server to the Docker container of a Python Claude Agent SDK agent so that conversations can continue. It exists because the ephemeral tier, which runs one prompt per container, cannot hold a conversation: each `docker run` begins a fresh session. A session is one conversation, made of the prompt history, tool calls and results that the SDK writes to disk. The hybrid tier keeps a long-lived process that accepts follow-ups and resumes the right session each time.